**The bar under the balance**

The bar under the balance on the Claude for government Billing page conveys two things. Its length shows only the credit that was used, so credit that expired unspent does not lengthen it. Its color follows the spend alerts, the warnings raised as the billing account's balance runs low and again when it runs out. The billing account is the pool that funds the organization.